**If I list groups on a Claude Enterprise invite, is the person added to them right when I send it?**

Not yet. The groups in `rbac_group_ids` are assigned when the person accepts the invite. The field is optional on `POST /v1/organizations/invites` and takes group IDs, which begin with `rbac_group_`, for example `"rbac_group_ids": ["rbac_group_01UvWxYzAbCdEfGhIjKlMn"]`.

Using it changes what your Enterprise Admin API key must hold. A group can carry roles, and joining the group can grant the permissions attached to those roles. For that reason a non-empty list requires the `write:rbac_groups` scope in addition to the `write:members` scope that every invite creation needs.